**After setup creates a CA, which algorithm does it have?**

A colleague reviewing a Claude Enterprise MCP tunnel may ask about the certificate authority (CA) produced during setup. The answer depends on the release and on what made the CA. For release 3.0.0, which shipped on December 15, 2026, a CA created by the setup component used ECDSA P-384.